The director of a language school learns that his part-time bookkeeper wants to link the school's business account to Claude. His question is simple: would Claude be able to do more with the account than the bookkeeper can do herself?

The Qonto listing in the Claude marketplace addresses this for Qonto MCP, the connection that brings a Qonto business account into Claude. It states: "Every action runs with the same access you already have in the Qonto app."

According to the listing, then, Claude's reach matches that of the connected user. When the bookkeeper connects Qonto MCP, whatever Claude does through it, such as browsing transactions, issuing client invoices, or managing cards, runs with the access that she has in the Qonto app.